**Q: One plugin won't appear on the Plugins page. Log line: `archive has no sha256`. Fix?**

Add the digest of that plugin's archive to `marketplace.json`, the catalog file that lists the plugins in your marketplace.

In Claude Desktop on 3P, `archive has no sha256` in `main.log` is one of the known causes for a plugin that's missing from the **Plugins** page even though the marketplace itself loads. The message tells you that the catalog lists the archive without its digest, so the change belongs in `marketplace.json`.

If the plugin is still missing afterward, check where the archive is hosted. It has to be served from the same origin as `marketplace.json`.